AI Producer by OpusClip, a video-editing connector in the Claude marketplace, follows a short workflow according to its listing. The user uploads footage and then directs the edit in chat, covering cuts, captions, reframing and motion graphics. After that, the user opens the AI Producer preview, where the video can be refined or exported.